Archivists at a regional TV station start an agent that catalogs old footage, making dozens of tool calls to read tape logs and write records. For long stretches the screen shows nothing, and people restart the job thinking it froze. The agent runs on Claude Fable 5.1, and its system prompt still contains an old line: "Work quietly and report only when finished."

Claude Fable 5.1 tends to write few progress updates, the short messages telling a user where things stand, during long tool-calling turns. The fix takes two steps in order. First, delete any instruction that holds updates back, like that "work quietly" line. Second, ask for updates explicitly, for example:

```text
As you work, tell the archivist which tapes you have cataloged and what you are doing next.
```